The `~~design` placeholder in the product-management plugin of anthropics/knowledge-work-plugins represents whatever design tool the user connects. Figma is the included MCP server for the design category. Sketch and Adobe XD are listed as other options, in keeping with the plugin's rule that any MCP server in a category works.